`TaskCreated` is a hook introduced in Claude Code 2.1.84 that fires when a task is created via `TaskCreate`. The same version extended the `WorktreeCreate` hook to support `type: "http"`. An HTTP `WorktreeCreate` hook returns the path of the created worktree in its response JSON, at this location:

```
hookSpecificOutput.worktreePath
```